**Q: I start every .NET host with `CreateDefaultBuilder` out of habit. Any reason not to do the same in my C# MCP server?**

There is one if the server uses the STDIO transport. For that kind of Model Context Protocol (MCP) server, create the builder with `CreateEmptyApplicationBuilder` instead:

```csharp
var builder = Host.CreateEmptyApplicationBuilder(settings: null);
```

The empty builder ensures that the server doesn't write any additional messages to the console. That is important because output on stdout corrupts the JSON-RPC messages of a STDIO server and breaks it. The swap is only necessary for STDIO, so a server on another transport doesn't have to give up `CreateDefaultBuilder` for this reason.